A developer building a travel-planning app has an agent session running in Claude Managed Agents and needs a way to pass it whatever the traveler types next. Everything a client tells a Managed Agents session travels as an event, and events are sent with `POST /v1/sessions/{id}/events`, where `{id}` is the session's ID. The Python SDK wraps that endpoint as `client.beta.sessions.events.send`, which takes the session ID and an `events` list:

```python
client.beta.sessions.events.send(session.id, events=[...])
```

Each item in the list has a `type` field naming the kind of event. The traveler's text goes in a `user.message` event. When the app later needs to stop the agent or return the result of a custom tool, it calls the same method with a different event type, such as `user.interrupt` or `user.custom_tool_result`.